To keep the users of a Claude Code plugin on one release until you decide to move them, put a `version` in the plugin's `plugin.json` manifest. They stay on it until you edit that value. To control the wording people read about the plugin when they open `/plugin`, fill in `description` in the same file, which sits in `.claude-plugin/`. With the example below, users remain on 1.0.0 and see the line about review, formatting and database tools:

```json
{"name": "my-plugin", "version": "1.0.0", "description": "Review, formatting, and database tools for this team"}
```